Dmitri leads a team whose agent commits code. He wants it kept out of the Git server's admin pages and allowed to push only to the team's own organisation, with a clear explanation when it tries elsewhere. In Anthropic Sandbox Runtime (srt), an entry in a network request rule such as `denyWrite` can be a plain string or an object with `path`, `unless` and `reason`:

```json
{
  "network": {
    "allowedDomains": [],
    "deniedDomains": [],
    "tlsTerminate": {},
    "allowWrite": ["git.example.com"],
    "denyWrite": [
      "git.example.com/admin",
      {
        "path": "git.example.com/**/git-receive-pack",
        "unless": ["git.example.com/my-org"],
        "reason": "Push to my-org only"
      }
    ]
  }
}
```

The string blocks writes under `/admin`. The object blocks pushes everywhere except the exception named in `unless`. `"tlsTerminate": {}` belongs here because a host whose requests a rule must read is refused unless TLS termination was set when the proxy started.